**Q: Why would JetBrains offer more than one coding agent when it already has its own?**

According to Anthropic's case study on JetBrains, the multi-agent approach rests on the view that different developers have different preferences and that different tasks may call for different AI capabilities. JetBrains therefore supports multiple agents within a consistent interface, which lets developers optimize their workflows without giving up the integrated IDE experience. Adding Claude Agent, built on Anthropic's Claude Agent SDK, next to the first-party agent Junie also fits JetBrains' philosophy of using the best innovations, whether developed internally or with Anthropic. The stated aim is to give developers best-in-class tools and the power of choice.